**Q: Our managed MCP server shows up as "internal-search" in Claude Desktop on 3P, and I'd like a friendlier label. I just edit `name`, right?**

Leave `name` alone. For users on Claude Desktop 20.24353.0 or later, set `displayName` (the **Display name** field) in the server's entry instead:

```json
{
  "name": "internal-search",
  "displayName": "Company Search",
  "transport": "http",
  "url": "https://mcp.example.corp",
  "oauth": true
}
```

Because `name` stays the same, users keep their sign-ins and the choices they made for the server's tools. Two things still depend on `name`: any rule that refers to the server uses it, and Claude Desktop versions earlier than 20.24353.0 display it.